"Save these meeting notes to disk" asks for a change outside the conversation. Working from text alone, Claude can explain what the file would contain or how to write it, yet no file appears. The same limit holds for emails that must be sent and records that must be updated. Such actions with side effects happen through the Claude API only when a tool performs them, which makes them a core case for tool use.